Claude Tag reads the top-level messages of a Slack group DM (a direct message among several people), whether or not they mention Claude. It responds in three ways. A top-level `@Claude` mention gets a reply in a thread under the message. A reply inside a thread that began with an `@Claude` mention reaches Claude with no further mention. A top-level post with no mention leaves the choice to Claude, which decides whether to reply.